**Worked example: a failed payment query at bunq**

Suppose a user of the neobank bunq contacts support because a payment failed. Anthropic's customer story about bunq uses this kind of query to show why banking support is hard to automate. The story refers to Claude without naming a model version.

A single failed payment query might require four checks:

1. Check the status of the card.
2. Verify the account details.
3. Confirm that the balance was available.
4. Analyze the transaction itself.

These checks have to run in a precise sequence, and security and accuracy must be maintained throughout. Across 20 million users with different languages and banking needs, the story says, traditional support models couldn't scale.

**Planning the investigation.** bunq uses Claude to handle such cases autonomously, planning a multi-step investigation and then executing it. The bank applies the same approach to transaction disputes and account issues. It also uses Claude's image recognition to process documents, handling receipts and verifying documents automatically.

**Producing output that code can read.** Reasoning through the case was only part of bunq's requirement. Its backend automations depend on structured outputs, meaning responses in a fixed machine-readable format such as JSON, and a single JSON formatting error could break entire workflows. bunq therefore needed a model that combined sophisticated reasoning with precise formatting. According to the customer story, the bank uses Claude to generate structured outputs such as error-free JSON for those automations.